Pop-ups on the desktop distract Hana while she edits documentation, so she switched them off in Claude Code. She still wants her own script to run and ping her phone when Claude Code has something to tell her, and she worries the two wishes conflict.

They don't. The `Notification` hook event runs whenever Claude Code sends a notification, and it keeps firing with desktop notifications turned off. The `preferredNotifChannel` setting, even with the value `notifications_disabled`, alters only how she is alerted and has no effect on whether a hook runs.

The event matches on notification type, such as `permission_prompt` or `idle_prompt`. Leaving out the matcher runs the hook for every type:

```json
{
  "hooks": {
    "Notification": [
      {
        "hooks": [
          { "type": "command", "command": "/path/to/notify-phone.sh" }
        ]
      }
    ]
  }
}
```